**Q: Which tools does the Merch Maker plugin expose? Exact names, please.**

The Claude marketplace listing for Merch Maker, a plugin that designs custom merch in the chat, names 19 tools. One is `account.profile`, and the other 18 share the prefix `shop.`:

```
account.profile
shop.browse
shop.cart
shop.choose_product
shop.collections
shop.open_link
shop.orders
shop.pick_design
shop.preview_collection
shop.products
shop.proposals
shop.propose
shop.publish_collection
shop.report_feedback
shop.round_status
shop.set_destination
shop.unpublish_collection
shop.update_cart
shop.update_collection
```

Two pairs are easy to confuse: `shop.propose` and `shop.proposals` are separate tools, as are `shop.cart` and `shop.update_cart`. Although names such as `shop.cart` and `shop.orders` appear in the list, the listing states that Merch Maker never places an order or takes payment on its own. The user confirms and pays on the checkout page at merchmaker.ai.